# Three setup runs on one Docker Compose host, annotated

An engineer deploys an MCP tunnel for a Claude Enterprise organization with Docker Compose. The setup component fails three times, and each time it logs `init failed` with a cause. Where a status follows `registering certificate`, the engineer works from that status. The default next step after any correction is to run setup again.

**Run 1: 503.** Nothing in the configuration needs editing. The engineer waits, then repeats setup with the same setup token.

**Run 2: 403 with a message that is neither `Permission denied` nor `Tunnel management API is not enabled`.** A colleague offers to issue a fresh token, which wouldn't help. This kind of 403 calls for checking every restriction that the organization uses. For the IP allowlist and Tenant Restrictions, the fixes are those for `HTTP 403 Forbidden`. Here the allowlist was the cause.

**Run 3: `Each tunnel has its own domain`.** The log speaks in Helm chart names even on Docker Compose, so the engineer translates:

| Name in the log | Docker Compose location |
| --- | --- |
| `tunnel.id` | `TUNNEL_ID` in `.env` |
| `tunnel.domain` | `TUNNEL_DOMAIN` in `.env` |
| A key of the `mcp-tunnel` Secret | A file in `data/` |

Both `.env` values are compared with the tunnel's page under **Organization settings > Tunnels** in claude.ai. `TUNNEL_DOMAIN` differs, so the engineer corrects it and reruns setup. Had both values matched, setup would have stored a wrong value, and the procedure for correcting a wrong tunnel domain or ID would apply.

A 404 `Tunnel not found` starts with a similar comparison, of the ID alone. A mismatch means fixing the ID, and a match means running setup with a new token, because the current one belongs to another tunnel.